Every Monday, a medical writer fills a spreadsheet with new melanoma papers. He types in each author list and publication date by hand and pastes in the abstracts one at a time.

The PubMed connector for Claude handles both the finding and the details. Through it, Claude searches PubMed, the biomedical literature database, using keywords, authors, journals or advanced query syntax. For the articles it finds, Claude retrieves metadata, meaning the descriptive record of a paper: the abstract, authors, publication date, citations and a link to the full article.

The writer could start with "Find recent studies about immunotherapy for melanoma." He could then follow up on a single result with "Who were the authors for that study?" or "When was that paper published?" and move the answers into his spreadsheet.